"We never touched that setting, so what should it be?" asks the developer of a podcast show-notes generator that is switching to Claude Fable 5.2. His requests have never specified how hard the model should work.

The setting is `effort`. On Claude Fable 5.2, it determines how much the model thinks, how many tool calls it makes, how long a turn takes and how many tokens it uses. Tuning begins by writing `high` into the request explicitly, even though `high` is also the default for Claude Fable 5.2 on the Claude API. He then runs the same evals at `medium` and at `xhigh` and compares all three results. Effort levels rank the same way across Claude models, but the amount of thinking at each level can differ, so a sweep done on an earlier model should be rerun on Claude Fable 5.2.